# Workshop Speaker Notes: Defining Claude Managed Agents as Code

**Opening poll.** Ask who already has Terraform in their project. For everyone who doesn't, the recommended way to manage Claude Managed Agents resources is `ant apply`, part of the Anthropic CLI. The rest of the hour is for people who will use the Anthropic Terraform provider, which is in beta and may introduce breaking changes.

**Finding the provider.** Write `anthropics/anthropic` on the board and have attendees compare it character by character with what they typed. No other address is official. Explain the stakes: a provider runs with the user's credentials, so installing a look-alike hands those credentials to someone else's code.

**The copy-paste habit.** Many attendees have already created agents through the Claude API and will want to paste that request body into HCL. Tell them not to, since the two shapes can differ. The agent's `tools` argument is the example to show, because the provider keys each entry by tool type:

```hcl
{ agent_toolset_20260401 = {} }
```

**Where arguments come from.** Point to three places:

- the resource's own page on the Terraform Registry
- `docs/resources/` in the GitHub repository `anthropics/terraform-provider-anthropic`, as an alternative to the Registry page
- `examples/` in the same repository, for configurations that work

**Closing exercise.** Have each pair pick one resource, open its Registry page, and list the arguments they would need.